`list_tabs`, `new_tab` and `close_tab` are three tab-management tools in the Claude Messages API browser toolset. `list_tabs` lists all open tabs, giving each tab's tab_id, title and URL. `new_tab` opens a new empty tab and returns its tab_id. `close_tab` closes the tab whose identifier is passed in its `tab_id` string field.

```
BrowserCloseTabInput
  tab_id: string
```